Sending "Hello, world" to `claude-opus-5-5` on Microsoft Foundry from a shell takes two environment variables, one for the Foundry resource and one for the API key. The request declares JSON content, selects API version `2026-10-21`, passes the key in `api-key`, gives curl `--max-time 600` and sets `max_tokens` to 1024. Put together, this is the Claude Messages API call with curl:

```bash
curl https://$ANTHROPIC_FOUNDRY_RESOURCE.services.ai.azure.com/anthropic/v1/messages \
    -H 'Content-Type: application/json' \
    -H 'anthropic-version: 2026-10-21' \
    -H "api-key: $ANTHROPIC_FOUNDRY_API_KEY" \
    --max-time 600 \
    -d '{
          "max_tokens": 1024,
          "messages": [{"content": "Hello, world", "role": "user"}],
          "model": "claude-opus-5-5"
        }'
```